**Effort as the thinking control on Claude Sonnet 5.6**

Effort, set with `output_config.effort` in a Messages API request, takes over from older thinking controls when code moves to Claude Sonnet 5.6. It covers two cases. Code from any starting model that ran without thinking moves to adaptive thinking at `low` effort and raises its output limit. Code from Claude Sonnet 4.6, Claude Sonnet 4.5, Claude Sonnet 4, or Claude Haiku 4.5 also replaces its thinking budgets with an effort level, because Claude Sonnet 5.6 returns errors for thinking budgets.

```json
{
  "output_config": { "effort": "low" }
}
```